An operations manager at a metal stamping plant wants Claude to work with data from the production system on her shop floor, but the vendor offers no ready-made connection. She types, "Can you reach our MES?"

That request is what the `custom-connector` skill is for. It belongs to the Claude for Manufacturing plugin, published in the GitHub repository anthropics/claude-plugins-official, and its job is to get the plugin talking to a manufacturing system that has no vendor MCP, meaning no MCP server shipped by the system's own maker. She does not need to know the skill's name, because describing the need is enough for the right skill to pick it up. The phrases it is meant for include "connect our ERP," "we use SAP," "can you reach our MES," "set up a connector for this system," and "our system isn't supported."